**How far down does a chat delete reach into cloud sessions?**

*One of our chats continued in a session in the cloud, which holds a copy of a file, and that session kicked off another session. What do Delete file and Delete chat each remove?*

In the Compliance API for Claude Enterprise, Delete file does not delete a copy of the file that sits in a chat's session in the cloud. Delete chat goes one level deeper: for a chat in the unified Claude experience, it deletes the sessions that were started for that chat. It stops there. Sessions that those sessions started are not deleted.

In your case, deleting the chat removes the first session, while the second session remains. Both calls need the `delete:compliance_user_data` scope, and every successful delete is permanent.